**Cloning a repository from a sandboxed command on a Mac**

Marta builds a recipe website on her MacBook and keeps Claude Code's sandbox on, so the commands Claude runs are restricted. She wants Claude to clone a theme into a subfolder of her project and to start a fresh git repository for some test content. Until now she has run those git commands herself in a second terminal window.

The setting that fits is `sandbox.allowNewRepositories`. Claude Code 2.1.346, released December 11, 2026, added it for macOS. With it on, sandboxed commands can clone or create git repositories inside the project, which covers both of Marta's jobs because both land in her project folder.

She first runs `claude --version` to confirm that she has 2.1.346 or later, then turns the setting on. The setting was added for macOS, and the permission it grants is for repositories inside the project.